A first-year analyst at a boutique advisory firm has already pulled a target company's statements and operating figures out of a long offering memorandum, and she wants to know what has to happen before the material can go to an investment committee. The datapack-builder skill, part of the investment-banking plugin in Anthropic's financial-services GitHub repository, sets the order for turning such material into a data pack, a standardized Excel workbook of a company's financials. Document extraction is Phase 1. Phase 2, Data Normalization and Standardization, makes the numbers consistent and documents adjustments. Phase 3, Build Excel Workbook, lays them out in standard tabs with formulas. Phase 4, Scenario Building, applies only if projections are included, so a memorandum containing nothing but historical results skips that phase.